**Who does what when a customer keeps its own EFS bucket**

Enterprise Frontier Safeguards (EFS) on Claude Platform supports an arrangement in which a platform's customer, rather than the platform, holds the storage bucket and, optionally, a key. Two parties share the setup, and their jobs do not overlap.

The AWS side belongs to the customer. For an Amazon S3 bucket, the customer runs the setup file itself, and there is exactly one file it may run: the one offered in the Create in AWS step of the **Connect storage** dialog box.

The workspace side belongs to the platform. A linked workspace is a workspace tied to the user profile of one customer. When such a workspace already exists, the platform can turn on EFS in it through the Admin API, provided that its credential is able to attach storage. The exception is a workspace on Legacy zero data retention (Legacy ZDR), where EFS cannot be turned on.

The platform's job starts with reading rather than with an API call. It first reviews what turning on EFS changes. A workspace that is already serving requests needs a second review, of when and where Access Transparency turns on. Only then does the platform attach the bucket.

A key adds one more duty for the platform. If the customer uses a key, the platform attaches it to the linked workspace, either inside the request that attaches the bucket or in a request that follows. The timing is flexible, but the rule for traffic is strict: while the key is still unattached, the workspace must carry no requests. A single test request counts as a request and has to wait as well.